# Common Errors in Comparable Company Analysis

The comps-analysis skill in Anthropic's anthropics/financial-services repository gives Claude a list of mistakes to avoid when building a spreadsheet that values a company against its peers. The mistakes fall into three groups.

The first group concerns calculation. Market cap and enterprise value (market cap adjusted for net debt or cash) must not be mixed in formulas. A ratio's numerator and denominator must cover the same period, so a last-twelve-months (LTM) figure is not paired with a quarterly one. Formulas should point to cells instead of containing typed numbers. Percentages are easy to average incorrectly, and the skill says the median should be used. Several building habits support this group: absolute references such as `$C$6` lock the header row, percentages are formatted as percentages instead of decimals, and conditional formatting flags outliers, with values beyond 2 standard deviations suggested for color-coding.

Documentation makes up the second group. Any hard-coded input, meaning a typed value, needs a cell comment, and its absence is an error. For sourced data the comment names the exact origin, as in "FactSet consensus estimate as of 2024-10-02". For an assumption it gives the reasoning, as in "Estimated Enterprise Value as Market Cap + $50M net debt (from Q3 balance sheet, Q4 not yet available)". Hyperlinks to SEC filings, data sources or reports belong in the cells when possible, and omitting available ones is also listed as a mistake, along with using outdated data without disclosure. According to the skill, this documentation enables audit trails, data verification, assumption transparency and future updates.

Scope is the third group. An analysis goes wrong when it includes too many metrics without clear purpose, or when its peer set contains non-comparable companies with different business models.